A revoked connect token for a Claude Enterprise MCP tunnel can't open new connections. Connections that it opened before the revoke persist for a while and end within about 5 minutes. During an outage of Anthropic's token check, they end within 1 hour. The standard leaked token response continues after the revoke without waiting for these connections to close.